Claude Desktop, a Model Context Protocol (MCP) client, writes its log files to a directory that depends on the operating system:

| Platform | Log directory |
|---|---|
| macOS | `~/Library/Logs/Claude` |
| Windows | `%APPDATA%\Claude\logs` |
| Linux | `~/.config/Claude/logs` |

The files in these folders capture server connection events, configuration issues, runtime errors, and message exchanges, which makes them useful when debugging an MCP server.